A piano-tuning service lets customers reschedule through an assistant. Its calendar server refuses double bookings with an error, and the developer is sketching extra plumbing to catch each refusal and pass the news to the model.

That plumbing already exists when a self-hosted sandbox worker in Claude Managed Agents (beta) wraps the calendar's MCP (Model Context Protocol) server as custom tools. The agent emits an `agent.custom_tool_use` event, the worker forwards the call, if it's allowed, over its open MCP session, and the response goes back as a `user.custom_tool_result`. When the server reports a tool error, the worker posts an error tool result, which the model can react to.

This covers errors that the server actually reports. For a server that hangs, set a timeout on the MCP client to get a faster and clearer failure. The prebuilt `EnvironmentWorker` exists only in the Python, TypeScript, and Go SDKs.